Billing for risk detection in self-hosted Claude Managed Agents falls on your organization. Risk detection has Claude review agent sessions for risky behavior, and those reviews are calls to Claude Haiku 5.5 that are made through your inference provider. The checks are therefore a billed activity, and pricing is worth looking at before you turn the feature on.